# How Claude Code locates Git Bash on Windows

Claude Code on Windows can work with either of two shells. Git Bash, which comes with Git for Windows, is optional; in its absence Claude Code turns to the PowerShell tool. Only when both shells are missing does it report "Claude Code on Windows requires either Git for Windows (for bash) or PowerShell".

## Auto-detection

With the environment variable `CLAUDE_CODE_GIT_BASH_PATH` unset, Claude Code searches for `bash.exe` in two stages. The default install locations, `C:\Program Files\Git` and `C:\Program Files (x86)\Git`, come first. The second stage takes the `git` found on your `PATH` and uses the `bin\bash.exe` belonging to that installation.

## The exclusion rule

The second stage passes over some copies of `git`. One that sits in the folder where Claude Code was launched is skipped. So is one below that folder whose path contains `node_modules` or a virtual-environment folder such as `.venv` or `env`. For example, after a launch from `C:\dev\env\myproject`, a Git at `C:\dev\env\myproject\Git` is skipped. The rule exists so that Claude Code doesn't run an executable that a project placed there.

## Naming an installation explicitly

A Git in a skipped location is still usable if you name it yourself. Run `where.exe git` in PowerShell to find the installation, then put the path of its `bin\bash.exe` into settings.json:

```json
{
  "env": {
    "CLAUDE_CODE_GIT_BASH_PATH": "C:\\Program Files\\Git\\bin\\bash.exe"
  }
}
```

Replace the sample value with the path from your own installation.